**Credentials accepted by List Plugin Versions**

List Plugin Versions (`GET /v1/organizations/plugins/{plugin_id}/versions`), part of Anthropic's Plugins API for Claude Enterprise organizations, accepts two kinds of key:

- an Admin API key with the `read:plugins` scope or the `read:org_audit` scope;
- a Compliance Access Key with the `read:compliance_org_data` scope.

The `read:compliance_org_data` scope carries a condition: the endpoint accepts it only while the Compliance API is enabled.